**Can I validate Claude API Message Batch IDs with a fixed-length regex? I assume they always look the same.**

That would be fragile. The example response for Create a Message Batch (`POST /v1/messages/batches`) shows an ID with the prefix `msgbatch_`:

```json
"id": "msgbatch_013Zva2CMHLNnXjNJJKqJ2EF"
```

Both the format and the length of these IDs may change over time, so a strict pattern or a tightly sized database column could break later. Store the `id` as the string you receive and use it as is. Don't confuse it with `custom_id`, which you supply for each request inside the batch. That value does have a fixed rule: 1 to 64 characters matching `^[a-zA-Z0-9_-]{1,64}$`, unique within the batch.